Teams calling Claude through Microsoft Foundry, Claude Platform on AWS, or Amazon Bedrock (bedrock-runtime included) can get schema-conforming tool inputs as a stable feature. The same holds for Claude Models on Google Cloud, whether Google managed or Anthropic managed, and for the Claude API itself. On each of them the feature is strict tool use, enabled by `strict: true` on a tool definition.